**Competitor neglect and competitive mapping**

Competitor neglect, as Anthropic's Founder's Playbook defines it in its Idea stage chapter, is a startup-specific tendency to focus so intensely on one's own vision and execution that one systematically underweights what others are doing in the same space. The remedy the guide proposes is to ask Claude for the most compelling argument that a competitor would succeed while the founder does not. That argument can cover why the rival's approach is better, why customers would choose the rival, and why the founder's differentiators may be less defensible than assumed.

To give the exercise structure, the playbook has Claude divide the competitive landscape into four tiers: direct competitors, indirect competitors, potential acquirers, and adjacent players who could move into the space. Claude then argues why each tier poses a genuine threat. The guide warns against settling for the version of the threat that is easiest to dismiss.

Customer reviews are another place to learn about competitors. The playbook says Claude Code can synthesize reviews across G2, Capterra, Reddit, and the App Store to surface recurring complaints and unmet needs, which it describes as essentially free qualitative research on competitors' customers. In the accompanying exercise, the founder directs Claude Cowork to identify the top complaints that existing solutions haven't resolved. If the founder's hypothesis addresses one or more of them, the guide counts that as strong evidence of problem-solution fit, meaning evidence of solving a real problem for real people. If it addresses none, the guide says that is worth knowing too.

None of this work is done once and filed away. The playbook tells founders to repeat market research and competitive mapping through the MVP and Launch stages whenever their hypothesis evolves.